**Briefing: Cowork web and mobile transcripts in Anthropic's Compliance API**

On August 3, 2026, Anthropic announced a beta addition to the Compliance API. Cowork sessions that start on claude.ai web or mobile became available through it, and Claude Enterprise organizations can retrieve their transcripts. Anthropic's stated purpose is that compliance teams can include these sessions in their audit process.

Three conditions define the release. The account type is Enterprise, the sessions covered are Cowork sessions started on web or mobile, and the feature was announced as a beta. Anthropic's changelog lists it under the Claude product, for Security and Legal departments.

The release comes with two endpoints, both of them GET requests:

```
GET /v1/compliance/apps/sessions/remote
GET /v1/compliance/apps/sessions/remote/{session_id}/messages
```

The first endpoint lists the Cowork sessions that were started on claude.ai web or mobile. The second returns the transcript of a single session, which is named in the path by the `{session_id}` placeholder. The two paths share the same beginning, and the transcript endpoint adds the session's identifier and the word `messages` to the listing path. A compliance team at a Claude Enterprise organization therefore has one call for seeing which sessions exist and a separate call for reading one of them.